**`server_tool_results` in `url_sources`**

`server_tool_results` is an optional key of the `url_sources` parameter on the Claude API web fetch tool in the beta Messages endpoint. It selects which server tools' results contribute URLs that the tool may fetch. One limit holds whatever the setting: only `web_search` and `web_fetch` results ever contribute, even under `{"type": "all"}`.

```json
{
  "type": "web_fetch_20250910",
  "name": "web_fetch",
  "url_sources": {"server_tool_results": {"type": "all"}}
}
```